"It gives good advice, but it can't reach any of the services we use." That complaint came from wedding planners testing an event-coordination app that Rafael built on the Claude API. They wanted the assistant to work with outside services as well as talk about them.

Remote MCP servers address this kind of gap. They provide remote access to various services and tools through the MCP protocol, and this expands the capabilities available to both developers and end users. Rafael gains tools he can offer in the app, and the planners gain an assistant with wider reach.

Several companies have deployed these servers, and Rafael connects to them with the Anthropic MCP connector API. What he can add depends on what each server offers, so he begins with its documentation. He should pick only servers he trusts and review each one's security practices and terms before connecting.